**Showing a stronger model's plan in your logs**

Logging the guidance that a Claude agent received requires an advisor whose output isn't encrypted. With `claude-opus-5-6` in that role, the executor model can use the advice while your application cannot read it. Switching the tool entry to `claude-opus-4-8` changes that:

```python
tools=[{"type": "advisor_20260301", "name": "advisor", "model": "claude-opus-4-8"}]
```

In this Python SDK argument for the beta advisor tool, only `model` differs. Look for the guidance in the response's `content` (`Content` in C# and Go), inside the `advisor_tool_result` block.